**`inferenceGatewayOidcAuthFlow` and `inferenceVertexWorkforceAuthFlow` in Claude Desktop**

`inferenceGatewayOidcAuthFlow` sets the gateway sign-in flow, and `inferenceVertexWorkforceAuthFlow` sets the Workforce Identity sign-in flow. Both are enum MDM keys that Claude Desktop added in v1.25927.0 (2026-08-04). In JSON, used for local-file or bootstrap remote configuration, the setting is written as `inference.credential.authFlow`, and its value is either `browser` or `broker`:

```json
{
  "inference": {
    "credential": {
      "authFlow": "<browser|broker>"
    }
  }
}
```